`anthropic.APIStatusError` is the Python SDK exception to catch when a request on a message thread fails. Message threads are a Messages API beta that keeps a conversation on the server briefly. The thread-specific code, such as `thread_not_found`, sits in the error body at `error.details.error_code`. Indexing `e.body["error"]["details"]["error_code"]` directly is unsafe, because `e.body` may not be a dict and any nested key may be missing. This reader returns `None` in those cases:

```python
def error_code(e: anthropic.APIStatusError) -> object:
    body = e.body if isinstance(e.body, dict) else {}
    return ((body.get("error") or {}).get("details") or {}).get("error_code")
```